**Uploading an MCP resource to the Claude API as a file (Python)**

A resource from a Model Context Protocol (MCP) server can be uploaded as a file instead of being embedded in a message as a content block. The Python application reads the resource by URI through its own MCP session, converts it to a file object, and awaits `client.files.upload`. The object returned holds the new file's ID in its `id` attribute. The conversion step is handled by the Anthropic SDK helper `mcp_resource_to_file` from `anthropic.lib.tools.mcp`.

```python
from anthropic.lib.tools.mcp import mcp_resource_to_file

# client: AsyncAnthropic(); mcp_client: initialized ClientSession
file_resource = await mcp_client.read_resource(uri="file:///path/to/data.json")
uploaded = await client.files.upload(file=mcp_resource_to_file(file_resource))
file_id = uploaded.id
```